**Telling current deal endpoints from deprecated ones in Zoom Revenue Accelerator**

The path prefix shows whether a deal operation in the Zoom Revenue Accelerator API is current. Four operations under `/zra/deals` are current, while these four matching ones under `/iq/deals` are marked Deprecated:

```
GET    /iq/deals                      listDealsDeprecated
GET    /iq/deals/{dealId}             getDealInfoDeprecated
DELETE /iq/deals/{dealId}/activities  DeleteActivityFromTheDealDeprecated
GET    /iq/deals/{dealId}/activities  getDealActivitiesDeprecated
```

Together the two sets make 8 operations, which the Zoom plugin's reference in anthropics/knowledge-work-plugins lists under the tag named Deals.